Every fifty messages, a beekeeping advice app makes a separate call asking for a recap and splices it into the history by hand. Threshold compaction, a beta Claude Messages API feature, can replace that routine: the API writes the summary inside an ordinary request once input tokens hit a trigger. In Python with Claude Opus 5.6, each turn takes three steps:

```python
messages.append({"role": "user", "content": user_message})

response = client.beta.messages.create(
    betas=["compact-2026-01-12"],
    model="claude-opus-5-6",
    max_tokens=16000,
    messages=messages,
    context_management={
        "edits": [
            {
                "type": "compact_20260112",
                "trigger": {"type": "input_tokens", "value": 100000},
            }
        ]
    },
)

messages.append({"role": "assistant", "content": response.content})
```

The last line stores the whole content list, not only the reply text. Any `compaction` block, which carries the summary, therefore lands in the history with no extra code. The roomy `max_tokens` is deliberate, since that value also caps the summary.